A sailing-route planner already has the tide table that its agent usually requests through a custom tool. Hoping to skip a round trip, the developer puts that tool's answer among the events that open the conversation. The create call fails.

Claude Managed Agents (beta) refuses it because a session, the agent's instance within an environment, has no agent turn at the moment it is created. The `initial_events` list therefore can't hold events that respond to a turn: `user.tool_confirmation`, `user.tool_result` and `user.custom_tool_result`. It can't hold `user.interrupt` either, as there is no turn to stop. The accepted types are `user.message` and `user.define_outcome`.

The tide data can travel as message text instead. In Python:

```python
session = client.beta.sessions.create(
    agent=agent.id,
    environment_id=environment.id,
    initial_events=[
        {
            "type": "user.message",
            "content": [{"type": "text", "text": f"Plan a route. Tides: {tides}"}],
        },
    ],
)
```